**Q: I assumed the OpenTelemetry logs from Claude Desktop on 3P were anonymous, and that any captured text would land only in the file exporter I'm adding. Is that right?**

Neither assumption holds. The records that Claude Desktop on third-party (3P) exports to your OpenTelemetry Collector identify the user. When content capture is on, which you control with the `otlpContentCapture` key, the records also hold content such as what people type and what Claude answers.

That content isn't limited to the file exporter or the S3 exporter. The other exporters in the collector's logs pipeline receive it as well. If your pipeline already forwards logs to another backend, that backend gets the captured text too, so look at the pipeline's whole exporter list before you turn capture on.